Why does a workspace key not work against `/v1/organizations/cost_report`? Keys limited to one workspace are not valid for the cost and usage report endpoints of Claude Console organizations. The caller needs a personal or service account key scoped to the organization, an access token carrying the `org:admin` scope, or a Console Admin API key that begins with `sk-ant-admin01-`. The requirement exists because these endpoints, known as the legacy Usage and Cost API, sit inside the Admin API.